A museum audio-guide app lets visitors ask follow-up questions as they walk the galleries. Its developer has the conversation held on Anthropic's side and wants to know what becomes of it once a visitor puts the phone away.

The feature is message threads, used through `thread` on the Claude Messages API (`/v1/messages`). A thread's contents are the conversation, the system prompt and the tools. They are held in memory, encrypted under a server-managed key, and never written to durable storage. Deletion comes no more than 1 hour after the thread's last use, so the limit is counted from the visitor's latest exchange.

Short-lived storage does not make the feature eligible for special arrangements. Message threads qualify for neither zero data retention (ZDR) nor HIPAA readiness.